**Is there a way in Terraform to see which Slack channels and workspaces a Bundle is attached to?**

Yes. The Anthropic Terraform provider, installed from the source address `anthropics/anthropic`, has a data source named `anthropic_beta_claude_tag_bundle_targets`. Given a Bundle's identifier, it returns that Bundle's Bundle Targets. A Bundle Target is a record of one attachment, either to a Slack channel or to a Slack workspace. The records come back in a read-only list called `items`. The provider is in public beta, and Anthropic warns that continued development may bring breaking changes that require updates to your configuration.